**Questions and answers: when may an evaluation author use the MCP server's tools?**

The mcp-builder skill in Anthropic's anthropics/skills repository contains a guide to writing evaluations, meaning question sets that test whether an LLM can solve hard problems with an MCP server's tools alone. The guide controls when and how the author touches those tools.

*What is the overall sequence?*
There are five steps: (1) Documentation Inspection, (2) Tool Inspection, (3) Developing Understanding, (4) Read-Only Content Inspection and (5) Task Generation. Step 5 yields 10 human-readable questions, which an LLM should be able to answer with the server.

*Does Tool Inspection involve running the tools?*
No. In step 2 the author lists the tools and works out their input/output schemas, docstrings and descriptions without calling them. Step 3 cycles through steps 1 and 2 multiple times to refine that understanding and to design tasks that are reasonable and realistic yet very challenging.

*When do calls begin?*
They begin in step 4, where the tools serve to find specific users, channels, messages, projects or tasks for realistic questions. Tools that modify state are off limits. The guide says to parallelize the step with sub-agents that explore independently, each performing only read-only, non-destructive and idempotent operations.

*How large should a call be?*
Calls should be small. Some tools may return enough data to exhaust the context, so exploration proceeds through incremental, targeted calls with pagination, and every request uses the `limit` parameter to keep results below 10.

*May the author read the server's implementation to learn how a tool works?*
The guide forbids it. The code of the MCP server implementation is not to be read at any stage.